**Q: I assumed the k12-check-for-understanding skill has Claude verify each math question while drafting it. Correct?**

No. In this skill from Anthropic's anthropics/k12-teacher-skills repository, the two verification gates run on files that already exist in `$OUTPUT_DIR`, the location where the student handout and teacher guide are written. If Claude reaches the verification instructions while still composing items, it is early: it is told to finish both files, read them back and work from that text. The skill's reasoning is that the author already knows which answer was intended, so a keyed item with two correct answers looks fine. To counter that, the gates read each item back as text, require writing things down, and run after the files exist.